Strict tool use, switched on by `strict: true` on a tool, makes Claude Fable 5.2's tool call match the tool's schema. Since that model rejects forced tool choice, pair it with `tool_choice` left at `auto` and an instruction that names the tool. If a tool was forced only to obtain schema-valid JSON, JSON outputs are the better replacement. Neither feature is available for Claude Fable 5.2 in an organization with customer-managed encryption keys. There, keep `auto` and the instruction, omit `strict`, and validate the tool input in code.

```json
{"tool_choice": {"type": "auto"}}
```